**The model ID `claude-fable-5-2`**

`claude-fable-5-2` identifies Claude Fable 5.2 and replaces `claude-opus-5` in Messages API code that migrates from Claude Opus 5. In Python:

```python
model = "claude-opus-5"  # Before
model = "claude-fable-5-2"  # After
```

Changing the ID also changes which rate limit applies. Claude Fable 5.2 has a rate limit separate from the one for Claude Opus 5, and its token limits are lower at each tier. Review your rate limits first, and move production traffic only after that check.